**Still low after December 14**

*I understood that the Cowork cloud-session connector undercount in the Claude Enterprise Analytics API ends on December 14, 2026, so later dates are complete for everyone. Ours still look low.*

That date doesn't settle it for every organization. Three numbers can be low on any date if your organization uses customer-managed encryption keys: `distinct_connectors_used_count` in user activity (in `cowork_metrics` and `chat_cowork_unified_metrics.sessions`), and each connector's `distinct_user_count` and `unclassified_call_count` in connector usage. Some other data-handling restrictions have the same effect.

If you aren't sure whether such a restriction covers your organization, ask your Anthropic account team, who can confirm it.